Every morning, a freelance developer named Omar pastes the same long launch command, with its API key, into the MCP Inspector from a notes file. He would rather save it once under a short name.

The MCP Inspector CLI's `servers/add` method does this. He gives the target, any environment values with `-e`, `--method servers/add`, and the entry's name in `--server`:

```bash
mcp-inspector --cli node build/index.js -e API_KEY=secret --method servers/add --server my-server
```

This saves an entry called `my-server` in the Inspector's catalog of named servers, without starting or connecting to it. The `API_KEY` value goes to the secret store just as it would from the web UI. If that store is in-memory, a write with `-e` values is refused. The entry must go to the writable catalog (`--catalog`, `MCP_CATALOG_PATH`, or the default), since `--config` is refused.